**How consumer Claude data is protected while moving and while stored**

A Claude Pro subscriber's data is sometimes being transmitted and sometimes sitting in storage, and Anthropic protects it in both situations without the subscriber having to turn anything on. Accounts on Claude Free and Claude Max get the same treatment, as does Claude Code used from any of these consumer accounts. The protection is automatic encryption, which Anthropic applies both in transit and at rest.